**Q: With `"bypassPermissions"` in the Claude Agent SDK, my `allowedTools` list still restricts the agent to those tools, right? I plan to run it in a Linux container.**

It doesn't. The `"bypassPermissions"` mode runs tool calls without asking for approval, including calls to tools you didn't list in `allowedTools` (`allowed_tools` in Python). A few calls still go to your `canUseTool` approval callback. To block a tool, list it in `disallowedTools` (`disallowed_tools` in Python), which applies regardless of other settings.

Use this mode only in CI, containers or other isolated environments where the agent's actions can't affect systems you care about. For your container, check which user runs the process: on Linux and macOS, run the agent as a non-root user in this mode to avoid a startup failure.